**We're moving our EFS bucket Terraform into CI. Passing `-var "region=..."` is enough to pick the region, right?**

No, that variable is only half of it. The Terraform file for a customer-held S3 bucket with Enterprise Frontier Safeguards (EFS) on Claude Platform compares the `region` variable with the AWS provider's region, and stops with nothing changed if they differ. Give `AWS_REGION` the same value:

```bash
AWS_REGION=us-east-1 terraform apply -var "bucket_name=<bucket name>" \
  -var "organization_id=<organization id>" -var "region=us-east-1"
```

Because CI would be reapplying, use the region of the earlier apply. A first apply takes the region in the Claude Console's command, and with no Console command, Anthropic recommends `us-east-1`. If you applied with `user_profile_id`, pass it every time.